**Before moving stored responses to a new account**

Stored model responses that include thinking blocks may not carry over cleanly from one account to another. If Claude Haiku 5.5 generated those blocks, they are usable only by the producing account or by an account linked to it. The blocks come from adaptive thinking, the mode Claude Haiku 5.5 supports, where the model sets its own amount of thinking under the guidance of the effort parameter.